**Could someone paste one full Go request to Claude Opus 5.6 with reasoning I can read? I keep finding fragments.**

With the Anthropic Go SDK it takes three steps: declare the adaptive thinking config, put it in the request parameters, and send them. Adaptive thinking lets Claude decide how much to reason, and `Display` opts in to the thinking text, which Claude Opus 5.6 omits by default.

```go
client := anthropic.NewClient()

adaptive := anthropic.ThinkingConfigAdaptiveParam{Display: anthropic.ThinkingConfigAdaptiveDisplaySummarized}
params := anthropic.MessageNewParams{
    Model:     "claude-opus-5-6",
    MaxTokens: 16000,
    Thinking:  anthropic.ThinkingConfigParamUnion{OfAdaptive: &adaptive},
    Messages: []anthropic.MessageParam{
        anthropic.NewUserMessage(anthropic.NewTextBlock("How many r's in strawberry?")),
    },
}

resp, err := client.Messages.New(context.Background(), params)
if err != nil {
    log.Fatal(err)
}
```

Note the `&` on `adaptive`, since `OfAdaptive` takes a pointer. Thinking blocks arrive in `resp.Content` before the final text block.